Getting a booking site ready for launch has turned into a dozen related jobs for Rafael, a small agency's tech lead: forms, emails, tests, copy fixes. He tracks them in a notes app and keeps losing sight of which are done and which are waiting on his answer.

A Claude Code project is the better container. A project is a conversation where Claude coordinates parallel threads of work and reports back. It is the choice when there is a stream of related work rather than one task, and when the person wants to see which threads finished or need them.

Rafael can open the project from the Claude app for iOS or Android. Projects are in the cloud, so they remain an option when his computer will be off.